Amazon Bedrock is one of the cloud providers on which Claude Code keeps MCP skills off until an administrator turns them on. MCP skills are skills that an MCP server provides alongside its tools. For other sign-ins, compliance settings such as HIPAA, zero data retention, or customer-managed encryption keys restrict where these skills are supported. On a cloud provider, the administrator decides instead of those restrictions.